**Troubleshooting: everyone is faster with AI, but the team keeps getting different answers**

*Symptom.* Team members each use AI and each one gets through personal tasks more quickly. Even so, several people turn out to have asked their own AI the same question, the repeat answers are piling up, and they do not always match.

*Likely cause.* The team is using single-player AI, in which every member works with AI separately. Claude Academy's course "Building effective human-agent teams" likens this to wearing a super suit at work: the individual speeds up, but information is easily siloed, kept away from the rest of the team. Duplication follows from that siloing, since one person's answer is not where the next person can find it.

*Why growth matters.* According to the course, the faster a team grows, the greater the impact that siloed context can have on agent performance. A team that is adding people quickly has particular reason to look at this problem.

*Remedy.* Move toward multiplayer AI, where humans and agents work together in a shared space. One shared AI agent can then answer a recurring question a single time, where everyone can see the result, in place of many separate answers that may conflict.

*What to expect afterward.* Agents that work alongside humans in a shared space are able to be more proactive and more personalized. To decide where to begin, the course offers a reflection question: if an agent could see your team's shared space today, what would you want it to notice first?